**Three Admin API calls that set up a CMEK**

The Admin API on Claude Platform sets up a customer-managed encryption key (CMEK) with three calls, made in a fixed order. The first creates an external key. The second validates that external key. The third attaches it to a workspace, which can't be undone. This sequence does not apply on Claude Enterprise, Claude Platform on AWS, or Claude Models on Google Cloud (Anthropic managed). Each of those three has its own CMEK setup steps.